`LINEAR_ALLOWED_ORG_IDS` lists the additional Linear workspaces that may install the agent in the claude-quickstarts version of the Linear × Claude Managed Agents example. The first Linear workspace to install the agent owns the bridge, and an install from any other workspace is refused unless that workspace appears in `LINEAR_ALLOWED_ORG_IDS`. The old claude-cookbooks version had no such limit: it let any workspace that could reach the server install the agent.